**Where do S3 mount failures show up in a Managed Agents session on Amazon Bedrock? My send call gave me no error at all.**

Look for `session.error` events. In a session that has an `s3_mount` or `s3_object` resource, these events report a mount or copy that failed, or a `working_directory` that cannot be created. They can report other causes too, so do not assume every `session.error` concerns S3 or the working directory.

Your call returned no error because the beta Send Events request (`POST /anthropic/v1/sessions/{session_id}/events`) does not wait for the sandbox in such a session and still succeeds if the sandbox does not start. The messages the session accepted are kept, so there is no need to send them again.